**Q: I assume the key metrics summary from `/financial-statements` includes the effective tax rate along with the margins. Correct?**

Correct. The key metrics summary template in the financial-statements skill of Anthropic's finance plugin covers six metrics: revenue growth, gross margin, operating margin, net margin, OpEx (operating expenses) as a percentage of revenue, and effective tax rate. Five of them are shown for the current and prior period, with the change given in percentage points (pp). Revenue growth is the exception, appearing only as a percentage in the Change column.

```
KEY METRICS
                              Current    Prior      Change
Revenue growth (%)                                  X.X%
Gross margin (%)              XX.X%      XX.X%      X.X pp
Operating margin (%)          XX.X%      XX.X%      X.X pp
Net margin (%)                XX.X%      XX.X%      X.X pp
OpEx as % of revenue          XX.X%      XX.X%      X.X pp
Effective tax rate (%)        XX.X%      XX.X%      X.X pp
```